**Avoiding wasted context in tool output**

Oversized tool output has two costs: it consumes context, and it buries the details that Claude is looking for. The remedy for tools used with the Claude API is to trim each response to the fields that inform Claude's next step. Identifier choice matters too, and a slug or UUID, being stable and semantic, is preferable to an opaque internal reference. Output designed this way is described as high-signal information.